In the warehouse logistics channel, shift supervisor Dana mentions `@Claude` to ask for a recap of the overnight thread. The name appears with its **APP** badge and the message posts normally, but no answer comes. She tries twice more with different wording and gets the same silence.

Rewording will not help. The badge shows that the Claude app is installed in the Slack workspace. When a mention sends but Claude doesn't reply, the next step is to have Claude Tag (Claude in Slack) enabled for that channel. The person who does this is the Claude organization admin. Dana should ask that admin to enable Claude Tag for the logistics channel and send them the Claude Tag setup guide. A Slack admin is the one to contact when `@Claude` shows no **Claude** entry with an **APP** badge at all.